Practice-area templates, Semester and Output safeguards are sections of the clinic profile, the saved configuration of Anthropic's legal-clinic plugin, and `/legal-clinic:customize` can adjust each. Practice-area templates records which templates are active (immigration, housing, small business, family, expungement and others) plus any local overrides. Semester covers the current semester, active students, rollover rules and the handoff memo format. Output safeguards covers plain-language standards for client-facing outputs, deadline warning rules and privilege labeling.